**I'm new to local SEO and keep seeing "geo-grid scan." What does that do in the Local Falcon plugin, and can Claude start one or just read old ones?**

Both are possible through the Local Falcon MCP server, the plugin that links Claude to your Local Falcon account. A geo-grid scan checks a business's visibility from dozens of surrounding coordinates simultaneously, so you see results from many nearby points in one run. The server can run these scans, and it can also retrieve scan reports, which come with AI-powered analysis, according to the Claude marketplace listing. The scan tools named in the listing include:

```
runLocalFalconScan
listLocalFalconScanReports
getLocalFalconReport
listLocalFalconAutoScans
```